The warehouse API that Sofia's helper agents will eventually call is not ready, but she wants to see today whether spawning and reporting happen in the right order. She needs fake work that takes a predictable time.

The async subagents demo in the Claude Cookbook recipe "Async multi-agent orchestration" (Anthropic Python SDK, asyncio) uses a trivial client-side `sleep` tool as a stand-in for domain logic. It takes one required integer, `seconds`, with minimum 0 and maximum 10.

```python
SLEEP = {
    "name": "sleep",
    "description": "Sleep for the given number of seconds, then return.",
    "input_schema": {
        "type": "object",
        "properties": {"seconds": {"type": "integer", "minimum": 0, "maximum": 10}},
        "required": ["seconds"],
    },
}

async def dispatch_sleep(block) -> str:
    s = int(block.input["seconds"])
    await asyncio.sleep(s)
    return f"slept {s}s"
```

The async handler receives the tool-use block, awaits `asyncio.sleep(s)`, and returns text such as `slept 2s`. Once the warehouse API exists, Sofia drops in her own tool and handler.